A research assistant for a newsroom works through dozens of lookups per story. Its developer allowed three failures for the whole job, and long jobs now die from a few scattered connection drops, each of which recovered fine.

Retries of the streaming beta tool runner in the Claude TypeScript SDK should be capped on consecutive failures. The counter resets whenever a turn completes, meaning `finalMessage()` has returned that turn's message.

```typescript
for (let attempt = 0; ; attempt++) {
  try {
    for await (const messageStream of runner) {
      const message = await messageStream.finalMessage();
      attempt = 0; // this turn completed
    }
    break;
  } catch (err) {
    if (err instanceof Anthropic.APIError || attempt >= 2) throw err;
    runner = client.beta.messages.toolRunner({ ...runner.params });
  }
}
```

Here `runner` comes from `client.beta.messages.toolRunner` with `stream: true`. The error is rethrown once `attempt >= 2`, so a turn that keeps failing ends the job. The `stop_reason` checks are left out of this sketch.